Only one pair of transitions in the lifecycle of a Claude customer-managed encryption key (CMEK) runs both ways. Disabling the key or removing Anthropic's access stops requests from succeeding within 1 hour, which is the unavailable state. Re-enabling or restoring access lets Claude read and write data again, which is the in use state. The other moves run in one direction. A key that has been attached never returns to not attached. A key erased while in use or unavailable ends in the deleted state, where Anthropic can't recover the data.